**Q: I'm new to all this, so bear with me. Say I've got a contract to review and I've added Lawve AI. How do I find something useful, and can I see what's in it?**

You search the Lawve AI catalog from inside Claude. Lawve AI is a plugin in the Claude marketplace that offers a curated library of legal skills, each covering a specific workflow, and contract review is one of the workflows its listing names. Look through the catalog for the skill that fits your task. Once you find a candidate, you can preview its practitioner-authored instructions, so you can read what the skill contains. According to the listing, the authors are practicing lawyers, in-house counsel and legal technologists.